When testing a change meant to speed up a Claude API workload, trust the direction of the result more than its size. Knowing that a lever such as prompt caching or lower effort made things faster or slower is more dependable than the precise number of seconds. Additional trials cut down the noise, though the expense can grow prohibitive. The underlying reason is that Claude API latency is nondeterministic.